At its launch on May 1, 2024, the Claude Team plan offered the full Claude 3 model family, including Opus, Sonnet and Haiku. Anthropic described these as a suite of AI models tailored for different use cases and said that teams and business users could choose the model best suited to their specific business needs. Access to the Claude 3 family was one of the features Anthropic listed for the plan.